When processing fails for a request in a Claude API Message Batch, the failure is wrapped in two layers. The outer layer, at `result.error`, is a `BetaErrorResponse` with `type: "error"` and a `request_id` that may be either a string or null, so code should allow for a null value. Inside it, another field named `error` holds the `BetaErrorObject`. The result that contains all of this has `type: "errored"` and is called `BetaMessageBatchErroredResult`.